An engineering manager at a logistics software company must estimate what an automated bug-fixing service will cost per ticket. She wonders whether a cheap first try followed by a stronger second try really beats doing everything carefully once.

Anthropic measured this with Claude Opus 5.5 on a SWE-bench Pro subset, varying the Claude API's effort parameter, which governs thinking, tool calling, and self-verification:

| Policy | Tasks solved | Cost per task |
| --- | --- | --- |
| `low`, failures re-run at `high` | About 97% | About $0.17 USD |
| `medium`, failures re-run at `high` | About 97% | About $0.24 USD |
| Everything at `high` | 95.3% | $0.29 USD |

The re-run costs include the failed cheap attempts. At `low`, 13% of tasks failed and needed the second run. Starting at `low` cost a little over half as much as running everything at `high`, so it is the policy to try first on her test-checked tickets.